A QA engineer has a new agent and no list of the hosts it needs, and she would rather not open everything and read the logs. The Discover phase of the openshell-policy quickstart in anthropics/claude-quickstarts answers that question. It belongs in staging, on tasks she chose, with nothing in reach that she would mind the agent touching.

1. She sets `profiles.<name>.proposals: true`, so a blocked agent may propose a rule, and starts all three services: dispatcher, reviewer and audit collector.
2. She runs the agent on real tasks. Each rule it asks for is decided at once, and approved only if it proves inside the signed ceiling on network access.
3. `agentpolicy promote --profile <name>` shows grants that were given and used; `agentpolicy shrink --profile <name>` shows unused starting grants.
4. She repeats until promote has nothing to add.